**Our reviewers need something they can actually read. Which Enterprise Frontier Safeguards storage setting gives them that?**

**Safety Case and Transcript storage.** On Claude Platform on AWS, that setting determines where Anthropic sends Transcripts and Safety Cases for your team to read.

The other setting, **Sealed Safety Data storage**, won't help your reviewers. It determines where Anthropic sends Sealed Safety Data: prompts, responses and model reasoning, encrypted in Anthropic's format. Owning the bucket doesn't give your team the ability to read that data.

You don't choose between the two, though. To turn on Enterprise Frontier Safeguards (in beta) for a workspace, select your bucket under both settings on the workspace's Data retention page in the Claude Console.